**Worked example: giving a Slack channel S3 access through Claude Tag**

Priya, an organization Owner, wants Claude to read reports from S3 in her team's Slack channel. An admin with full Claude Tag management permission could do the same steps. Her AWS administrator has already created the identity provider and an IAM role called `ClaudeTag` in the standard AWS partition.

On the **Federated agent access** page she goes to **Cloud roles**, clicks **Connect an AWS role**, and types `arn:aws:iam::123456789012:role/ClaudeTag` into **Role ARN**. The connection will be named `ClaudeTag`, after the role. She enters the allowed hosts and confirms the trust policy.

A connection lives in an access bundle, and none in the **Access bundle** list suits this work. She clicks **New bundle**, fills in **Bundle name**, clicks **Create bundle**, and finishes with **Connect role**. At this point Claude can't use the role anywhere, since a bundle made in the dialog has no places until someone chooses them. Priya applies it to her team's channel. If another team needs the role, she will apply this same bundle there, because a role connects in a single bundle only. Channels with guests and Slack Connect channels have their own limits.

Next she tells Claude what the role is for by adding this line to the scope's custom instructions:

```text
Use the AWS CLI to read the S3 bucket example-reports in us-west-2. AWS access is already set up.
```

A teammate starts a new thread, which gets the connection automatically. Another teammate is in a thread that began earlier. He asks Claude to use AWS, and when Claude still can't, he sends `@Claude !restart` in that thread. Claude carries on from a fresh session that has the organization's current configuration.